A wealth adviser is handed a page of ratios for a public company and asks how the free cash figure and the return figure were worked out, since she wants to explain them accurately.

In Task 2 (Financial Modeling) of the initiating-coverage skill, from Anthropic's anthropics/financial-services repository, those numbers sit on the "Historical Metrics" sheet, which Claude calculates from the extracted statements. Free cash flow is CFO (cash from operations) minus CapEx, and the sheet also shows FCF margin. ROIC is an approximation, NOPAT / Invested Capital. The current ratio is Current Assets / Current Liabilities.

The sheet also reports year-over-year (YoY) revenue growth, gross margin, EBITDA margin, operating margin, net margin and the Debt/Equity ratio. When she describes ROIC, she should say it is approximate, because the skill labels it that way.